**A hot lead listed fourth waits until lunch**

A summary of new inquiries is meant to make a business owner act. If a hot lead sits fourth in a chronological list of seven, it waits until lunch. Arrival order is therefore the wrong way to sort such a digest, and the stated rule is "Hot first, always, with one instruction attached. Everything else after." Claude is given this ordering by the speed-to-lead skill in Anthropic's Small Business plugin, whose gotchas file names the failure "burying the hot lead."